**Cache points across multiple messages**

A cache point, the `{"cachePoint": {"type": "default"}}` part used for prompt caching with Claude on Amazon Bedrock, can span several messages, and assistant messages are included. An entire conversation history can therefore be cached up to a chosen position. With a user message, an assistant response and another user message that ends in a cache point, the work for all three is cached and can be reused.